**Q: Our credential spans several workspaces. Does the Anthropic Ruby SDK have a per-request way to name one, and which release introduced it?**

Yes. Version 1.69.0 (2026-09-04) of the Anthropic Ruby SDK added a `workspace_id` request option, meant for multi-workspace credentials like yours. Upgrade to 1.69.0 or later to use it.

Two further API changes shipped in 1.69.0. Usage reports gained Claude Tag category and user breakdowns. For Managed Agents, the limit on a vault refresh token was raised to 8192 characters. A separate `workspace_id` parameter on the user profiles methods came later, in version 1.71.0 (2026-09-15).